**Q: Claude User Profiles API: how do I add a customer, and what do I get back?**

Call the Create User Profile endpoint:

```
POST /v1/user_profiles
```

It registers one of your platform's end customers as a user profile, the record that the Claude platform's User Profiles API keeps for a customer you serve. What you get from the call is the profile's ID. You then send that ID on the requests you make for that customer, which is how a request names who it's for. The other single-profile endpoints, such as `GET /v1/user_profiles/{user_profile_id}`, also take a profile's ID in their path.